# Questions about running and tidying the assistant-ui Managed Agents quickstart locally

These answers apply to the spreadsheet-analyst demo at `managed-agents/assistant-ui` in anthropics/claude-quickstarts.

**What does a machine need?**
It needs Node 22 or later, plus an Anthropic account with Managed Agents access. `npm install` installs the project, `npm run dev` starts it, and the app is at http://localhost:3000.

**Will a machine-wide npm mirror setting interfere with the install?**
The included `.npmrc` pins the public npm registry so that such a config doesn't obstruct `@assistant-ui`.

**What happens if an older server is still running?**
`next dev` starts next to it, and traffic on port 3000 is split between them silently. Clicks may seem dead, or the SSE tail (the live event stream) may never connect. Exactly one PID should come back from `lsof -ti:3000 -sTCP:LISTEN`, and `lsof -ti:3000 -sTCP:LISTEN | xargs kill` removes strays. Omitting `-sTCP:LISTEN` makes lsof match unrelated processes as well.

**Why is the sidebar empty when sessions exist?**
Those sessions lack the tag `metadata.quickstart="assistant-ui"`, having come from another quickstart or the Console. The ownership check `ownedSession()` filters them by design.

**Should sessions be cleaned up?**
They are cheap, so archiving them from the sidebar is optional.

**What about the agent and environment?**
Both are durable and meant for reuse. A full teardown reads their IDs from `claude-lock.json`, the file provisioning wrote, and removes it so the next `ant apply` creates fresh ones:

```bash
ant beta:agents archive --agent-id "$(jq -r '.resources["./agents/spreadsheet-analyst.md"].id' claude-lock.json)"
ant beta:environments archive --environment-id "$(jq -r '.resources["./environments/spreadsheet-analyst.yaml"].id' claude-lock.json)"
rm claude-lock.json
```